**Q: Grafana API: how do I see what's firing right now?**

Use the read-only, Prometheus-compatible endpoints listed in the grafana-api skill's reference (grafana plugin, anthropics/claude-tag-plugins).

`GET /api/prometheus/grafana/api/v1/rules` returns all groups and their rules. Each rule has a `state` of `firing`, `pending` or `inactive`, plus `health`, `lastEvaluation` and a per-instance `alerts[]` array. You can narrow it with `dashboard_uid`, `panel_id`, `rule_name` and a repeatable `state` parameter:

```
GET /api/prometheus/grafana/api/v1/rules?state=firing&state=pending
```

`GET /api/prometheus/grafana/api/v1/alerts` gives a flat list of active alert instances instead. To read an external Alertmanager or Prometheus, replace `grafana` in the path with that datasource's UID.